**True or false: five claims about prompting Claude**

**"Lowering effort is the way to shorten Claude Opus 5's answers."** False. Claude Opus 5's default user-facing responses can run long, and a lower effort setting does not shorten them reliably. Tell the model explicitly to be concise.

**"Claude Fable 5.2 always announces its plan before it starts using tools."** False. Its first tool call might come with no word to the user about what is coming. Ask for an opening line in the prompt.

**"The look of my prompt can affect the look of the reply."** True. Prompt formatting might influence Claude's formatting, so taking Markdown (headings, bullets, bold) out of a prompt can reduce the Markdown that comes back.

**"Anthropic's sample `<avoid_excessive_markdown_and_bullet_points>` prompt bans lists completely."** False. Its list rule has two exceptions:

```text
DO NOT use ordered lists (1. ...) or unordered lists (*) unless: a) you're presenting
truly discrete items where a list format is the best option, or b) the user explicitly
requests a list or ranking
```

Outside those cases it tells Claude to incorporate items into sentences, and it forbids a series of overly short bullet points. Depending on the model, that strictness can suppress structure that the content needs.

**"If Claude has to write a model string for my app, the prompt should give the ID as well as the name."** True. The model ID, or model string, is the exact identifier used in API requests. For Claude Opus 5.6 it is `claude-opus-5-6`:

```text
When an LLM is needed, please default to Claude Opus 5.6 unless the user requests
otherwise. The exact model string for Claude Opus 5.6 is claude-opus-5-6.
```